**My session log shows an `auto` evaluation with "allow" and no reason code. Do I need to confirm it before the tool executes?**

There is nothing to confirm. On a Claude Managed Agents tool-use event such as `agent.tool_use`, this pair of fields means that the server, under the `auto` permission policy, determined the call safe and it ran:

```json
{
  "evaluated_permission": "allow",
  "evaluation": {
    "type": "auto",
    "evaluated_permission": { "type": "allow" }
  }
}
```

The missing `reason_code` is normal, because that field accompanies `ask` and `deny` outcomes. Sending a `user.tool_confirmation` for this event would be rejected with a 400, as it is for any event whose `evaluated_permission` is not `"ask"`. On `agent.custom_tool_use` events, `"allow"` instead means the call is yours to run.